# Choosing query parameters for List Review Cases

List Review Cases is the beta Claude API endpoint `GET /v1/compliance/review/cases`. It is callable with an Admin API key that has the `read:compliance_review_cases` scope. With no parameters, it returns compliance review cases from all organizations that the key can reach, both open and closed, newest first.

| Goal | Parameter |
|---|---|
| Cases that Anthropic is waiting for a response to | `status=open` |
| Cases that Anthropic has stopped waiting on | `status=closed` |
| Both kinds together | Omit `status` |
| Sort by when Anthropic sent the case | `order_by=created_at` (default) |
| Sort by when the case last changed | `order_by=updated_at` |
| Newest first | `order=desc` (default) |
| Oldest first | `order=asc` |
| Cases involving one user profile | `user_profile_id` |

Sorting applies to the `order_by` field first and to `id` second.

To see which unanswered cases have waited longest, combine `status=open` with `order=asc` and leave `order_by` at its default:

```bash
curl -G https://api.anthropic.com/v1/compliance/review/cases \
    -d status=open \
    -d order=asc \
    -H 'anthropic-version: 2026-10-21' \
    -H "Authorization: Bearer $ANTHROPIC_API_KEY"
```

To narrow by profile, use the query parameter rather than a header alone. Sending `anthropic-user-profile-id` without `user_profile_id` gets a 400 error. The filter selects any case in which a flagged message has that `user_profile_id`, even when other messages in the case belong to different profiles. It has two limits: a case drops out of the results once its messages' `user_profile_id` is null, and an ID that matches no reachable case returns no cases.